# Decision guide: special cases when a subagent becomes a tool

Step 4 of the skill in Anthropic's single-agent-loop-kit converts a handoff into a tool call. Four situations call for a specific response.

**Is the verdict `keep`?** Then the subagent stays a full handoff and is left alone. Make sure the main agent is told what happened once control returns, so later turns have that context.

**Is the main agent still a router forbidden to answer the user?** This is the case when no fold has happened yet, that is, no subagent has been turned into a skill and tools inside the main agent. A required field on the new tool can leave the router needing to ask the user for something. Allow that and nothing more, in a single sentence, and note it in `change.md`, the file that describes the variant's change.

**Can the main agent read data cheaply?** If it can, let it check the subagent's conclusion against that data before repeating the conclusion to the user. If it has no data tools, the evidence inside the result is all it has. Do not add a data tool, since that is a second change. List the check under what was skipped.

**Did the wrapper tool take on a hard limit?** Usually no rule moves, because the subagent keeps its prompt and its tools. When the wrapper does acquire one, such as a required approval or a cap on what the subagent may change, call the tool directly with a case that must be refused and keep that call as a unit test.

Whenever the tool is built, two failure paths are tested with no model in the loop and kept as unit tests: a call with a required field missing is refused, and a result that does not fit the schema comes back flagged.